The API key for a Claude deployment in Microsoft Foundry is displayed on that deployment's **Details** tab, which sits under **Build** > **Models** in the Foundry portal. Comparing the value there with the key configured in your application is the check to run when a request is rejected with `Invalid API key` or `401 Unauthorized`.